**Installing `secrets.yaml` for the self-hosted Agent Proxy**

`secrets.yaml`, the file that maps ids to credential locations and allowed hosts for Claude Code's self-hosted Agent Proxy, is installed differently per platform. On the proxy's Linux VM, this command lets the proxy's account read the file but not change it:

```bash
sudo install -m 640 -o root -g agent-proxy secrets.yaml /etc/agent-proxy/secrets.yaml
```

In Kubernetes, run this from the folder that contains the file, with the proxy's cluster context and namespace, to put it in a ConfigMap:

```bash
kubectl --context '<context>' -n '<namespace>' create configmap agent-proxy-secrets-file --from-file=secrets.yaml
```